# How to Pull a Month of Hourly Cost from `cost_report`

These steps apply to the Claude API's legacy endpoint `GET /v1/organizations/analytics/cost_report`, which needs a Claude Enterprise plan and an API key with the `read:analytics` scope. New integrations should use `GET /v1/organizations/analytics/cost`.

**1. Set the start.** `starting_at` is required and inclusive. Write it as an RFC 3339 timestamp with a timezone. Two lower bounds apply: it cannot precede 2026-01-01T00:00:00Z, and on the first page its UTC day can be at most 456 days before the current UTC day.

**2. Set the end.** `ending_at` is optional and exclusive. If you omit it, the range stops at now or at `starting_at` + 31 days, whichever comes first. No range may exceed 31 days. A value for either parameter that falls in a minute's last second, such as 23:59:59, is read as the start of the next minute.

**3. Pick the granularity.** `bucket_width` takes `1d`, `1h` or `1m` and defaults to `1d`. Hourly data needs `1h`.

**4. Raise the page size.** `limit` counts time buckets per page. Hourly pages hold 24 by default and 168 at most. Daily pages default to 7 with a cap of 31, and minute pages default to 60 with a cap of 256.

```
GET /v1/organizations/analytics/cost_report?starting_at=2026-03-01T00:00:00Z&ending_at=2026-04-01T00:00:00Z&bucket_width=1h&limit=168
```

**5. Follow the cursor.** March has 744 hours, so this range takes five pages at 168 buckets per page. Copy the response's `next_page` value into the `page` query parameter of the following request. The cursor is opaque, so pass it along unchanged.

```
GET /v1/organizations/analytics/cost_report?starting_at=2026-03-01T00:00:00Z&ending_at=2026-04-01T00:00:00Z&bucket_width=1h&limit=168&page=<next_page value>
```